**Finding out where an agent session stalled**

When a hosted agent hangs or runs slowly, the useful questions are which tools it called, how much time each took, and at what point progress stopped. Spans, metrics, and log events sent to a collector answer them. The Claude Agent SDK produces these from `query()` calls after you set its OpenTelemetry environment variables on the container or in the orchestrator. Expect no prompt text or tool inputs in the exported data unless you have opted in with the flags that enable them.